Archive the same memory store twice in Claude Managed Agents (beta) and only the first action produces a webhook, since re-archiving an already-archived store emits nothing. The event for that first action is `memory_store.archived`. Creation has its own wrinkle for handlers that match events to their own requests: a store can also come into being when an Anthropic-operated process clones one you already have. Both your own creations and those clones are reported as `memory_store.created`.